If a data-analysis assistant has been running with a particular model, system prompt, tool list and thinking configuration, its request for a server-side summary uses those same four things. None of them is swapped out for the summarizing call. Beyond carrying over the model, `system`, `tools` and `thinking`, the request supplies `"compaction": {"type": "summarize"}` and an output allowance in `max_tokens` roomy enough for the summary. This is how a request is assembled for on-demand compaction, the Claude API beta `compact-2026-09-04`.